Before his team tries a new add-on, a lead developer writes a short wiki note on what it offers. This week's add-on lets AI coding tools reach a Mac's clipboard history, and he wants the exact names of the tools it lists rather than a guess.

The add-on is Pasteapp, a plugin in the Claude marketplace made by Paste Team ApS. It is described as a local MCP server bridge for Paste, giving Claude Desktop, Claude Code, Cursor, Codex and other AI tools access to Mac clipboard history and pinboards. Under the heading "Tools", the Pasteapp listing names a single tool:

```
paste_status
```

His note can therefore say that `paste_status` is the one tool named in the Pasteapp listing, spelled in lowercase with an underscore. A teammate can check it at https://claude.com/marketplace/plugins/pasteapp.